**Keying grouped chat project rows reliably**

A report that joins Claude chat project rows on an RBAC group's display name breaks when that name is null, which happens after a group is deleted or when the name cannot be resolved. The tagged group id stays stable, so it is the value to join on. In the Claude API's beta Get Chat Project Usage endpoint, open to Claude Enterprise organizations with a `read:analytics` key, those fields are `rbac_group_name` and `rbac_group_id`. Rows contain `rbac_group_id` or `user_id` only if `group_by[]` requested that dimension.

```
group_by[]=rbac_group_id
group_by[]=user_id
```